**Address, location and token of a mounted repo**

Consider a Claude Managed Agents session (beta, Java SDK) that should see the GitHub project `org/mobile` under the directory `/workspace/mobile`. The project's web address, `"https://github.com/org/mobile"`, is the argument for `.url(...)`. The directory where the repository should appear is the argument for `.mountPath(...)`. A GitHub token such as `"ghp_your_github_token"` is the argument for `.authorizationToken(...)`. All three setters sit on the builder of `BetaManagedAgentsGitHubRepositoryResourceParams`:

```java
var mobileRepo = BetaManagedAgentsGitHubRepositoryResourceParams.builder()
    .url("https://github.com/org/mobile")
    .mountPath("/workspace/mobile")
    .authorizationToken("ghp_your_github_token")
    .build();
```